An empty task list during a Claude Code session can be expected behavior. It happens when the model is later than Opus 4.7, Sonnet 4.6, or Haiku 4.5, or when Claude Code doesn't recognize the model ID, as with a custom name served through an LLM gateway, and you haven't opted in. Background sessions and cloud sessions are exceptions on any model, and those three models and earlier ones are covered by default too. What's missing in the empty case is the set of task-tracking tools: the four Task tools, such as `TaskCreate`, or their replacement `TodoWrite`.